`start.sh` is the host-side entry point of the OpenShell quickstart for Claude Managed Agents. It runs `ant beta:worker poll`, using the environment key, against a self-hosted environment, which is a work queue that the user's machines claim sessions from. For each work item the script `on-work.sh` runs once. That script hands the session token over stdin to the worker, `ant beta:worker run`, which runs inside the session's NVIDIA OpenShell sandbox.

```sh
./start.sh
```